**Q: I want to see which connectors one cloud thread in my Claude project has, and disable one for just that thread. It won't affect anything else, will it?**

It will. To see the list at claude.ai/code, open the running thread and select **Connectors** from the **+** menu beside its message box. Connectors are the MCP servers connected to your claude.ai account.

Turning one off there removes it from that thread, but it also saves the choice as your account default. New threads and claude.ai chats then start without that connector until you turn it back on. If you only wanted it gone for one task, switch it on again afterward. Projects are in public beta on Pro, Max, Ultra, Team, and Enterprise plans.